Most tickets handled by a dependency-update bot are easy, and a test suite shows immediately whether each one worked, yet all of them get maximum care and cost. The effort setting on the Claude API trades quality for cost and speed. On long coding tasks in Anthropic's tests, `medium` cost about 30% to 52% less than `high`, and `low` about two thirds less. Scores were up to 34 points lower depending on task and model, and 3.3 points lower on one research agent.

Because this bot can detect failure, it can recover that loss. It runs each ticket at lower effort first, then re-runs only the failures at higher effort. Anthropic measured about 40% less cost than running everything at `high`, at the same pass rate or slightly better. The price is a second attempt on tasks that fail.